Remove a Telemetry Destination Workspace, a beta endpoint of the Claude API, needs a destination that has a workspace list. When a telemetry destination's `workspaces.type` is `all`, no such list exists, and `DELETE /v1/organizations/telemetry_destinations/{destination_id}/workspaces/{workspace_id}` returns 400. That status differs from the 404 that the endpoint gives when a list exists but the requested workspace isn't on it.